Before regenerating a report, Owen's backup script checks whether the file is already on the company's Model Context Protocol (MCP) server and how old it is. To learn that, it downloads the whole file. Saving the new version goes through a custom tool that a teammate wrote for that one server.

The charter of the MCP Filesystems Working Group addresses both habits under write and metadata operations for Resources, MCP's URI-addressed content. The group plans to define create, update and delete operations. It also plans a metadata read, `stat`, that answers existence, size and last-modified for one URI without fetching the body.

With `stat`, Owen's freshness check would skip the download, and his save step would correspond to create or update. These operations are planned specification work, to be delivered in Extensions Track SEPs (MCP proposals), so the script cannot depend on them yet.